**One run of `modernize-review`, in order**

`modernize-review` belongs to the code-modernization plugin for Claude Code and gathers a person's verdicts on mined business rules. A run has four stages; `$system` stands for the system's name.

**First, selection.** The scope argument picks among the undecided rules. With the default, `flagged`, the set is the P0 rules that have a suspected defect, an SME (subject-matter expert) question or less than High confidence, together with any rule named in the brief's open questions. The scope `p0` takes every P0 rule, and `all` takes every rule.

**Second, questions.** The command tells Claude to use the AskUserQuestion tool and never chat text. Each call covers at most four rules, and each rule gets its own question headed by its id. The question shows the title, the plain-English statement, the Given/When/Then in one line, the cited `file:line` locations, and any suspected defect or SME question.

**Third, records.** Once the answers are in `RULE_REVIEWS.json`, the file `analysis/$system/RULE_REVIEWS.md` is written from it: a short paragraph followed by a `Rule | Verdict | When | Title | Note` table in rule-number order. The report is then refreshed:

```
python3 "${CLAUDE_PLUGIN_ROOT}/scripts/build_report.py" $system
```

A failure here, or a missing `python3`, does not end the run. The refresh is a convenience, so the problem gets one line and the command carries on.

**Fourth, handover.** The person is pointed to `/code-modernization:modernize-brief $system`, to be run again if the brief exists and any rule changed. With an approved plan, the pointer is to the brief's next build command.